# Stored is not served: a short explainer on Plugins API releases

Two fields on a plugin in the Claude Enterprise Plugins API answer two different questions. `latest_version_id` names the newest version stored, and `served_version_id` names the version that members receive. An upload to `POST /v1/organizations/plugins/{plugin_id}/versions` does not always move the second one.

The pin explains most gaps. A pinned plugin is held to a chosen version, so an upload is stored and waits for someone to choose it. Without a pin, the upload is normally served once stored, and members can lose the plugin if content scanning is on.

An exception exists for unpinned plugins too. Rarely, the upload is stored but not served, which can happen while a version saved in claude.ai is waiting for its scan. Setting `served_version_id` to the new version resolves this, and the plugin becomes pinned as a result. That pin cannot be removed through the API or in claude.ai.

A careful release therefore reads the plugin twice. The first read records `latest_version_id`, which is needed to find out whether a failed upload was stored. The second compares `served_version_id` with the uploaded version's `id`. In the Python SDK:

```python
client = anthropic.Anthropic()
plugin_id = "plugin_01Hq3vX8kZcN2mB7pR4tY9wL"

before = client.organization.plugins.retrieve(plugin_id)
print(f"latest before upload: {before.latest_version_id}")

with open("dist/sales-toolkit.zip", "rb") as archive:
    version = client.organization.plugins.versions.create(
        plugin_id,
        files=[archive],
        release_notes="Adds the call-prep command.",
    )

after = client.organization.plugins.retrieve(plugin_id)
print(f"served: {after.served_version_id == version.id}")
```

The reads use the `read:plugins` scope, and the upload uses `write:plugins`.